Who can restart a session's idle clock on a self-hosted Claude Managed Agents server, and when? It is done as an administrator, and it targets every session that is idle or `paused`. With a paused agent the order is to wait until the agent is `paused`, reset the sessions, and unpause right afterward. The mechanism is an update session request that changes nothing, sent once per session.